An error log for a video-editing app's help assistant records status codes and throws away response bodies. It shows a run of 400s on fetches of flagged chats, and the developer has no idea where to begin.

The discarded body holds the answer. A 400 on a Safety Cases API message read (a request to read a flagged message on Claude Platform) reports its cause in `error.details.error_code`. In Python, with the response parsed as `body`:

```python
code = body["error"]["details"]["error_code"]
```

If `code` is `cmek_key_disabled`, the customer-managed key refused the read. If it is `storage_bucket_unreadable`, the app team's own bucket refused the read. A third value, `customer_storage_refusal_unattributed`, means it was one of those two. He fixes the cause that the code names and tries again, and if the error continues, he contacts his Anthropic account team.